**Q: What's fast mode? A smaller, distilled Opus?**

No. Fast mode on the Claude API serves the same Opus 5.5, run with a faster inference configuration. It gives up to 2.5 times the output tokens per second (OTPS), which is the rate at which the response is generated between the first token and the last. The trade is price: fast mode costs two times the standard price. Because the model itself is unchanged, you aren't lowering the ceiling on how hard a problem your application can handle. Its gain is mostly in OTPS rather than time to first token, so tasks made of many short calls might not justify the cost.